**`onUserJoin` and `onUserVideoStatusChanged` as video subscription triggers**

`onUserJoin` and `onUserVideoStatusChanged` are the two callbacks that the Zoom plugin's Video SDK Windows guide names for timing a video subscription. An app should subscribe to video only after one of them has fired. When the plugin's review examined the Windows samples, it found that all of them waited for these callbacks and so followed the pattern correctly.